**Choosing a search method for a museum assistant**

A museum's web developer, Tomasz, has cut the exhibition catalogue into passages and wants Claude to answer visitors' questions from them. He needs a way to pick the right passages for each question and wonders what most builders do at this point.

Semantic search is the most common approach for finding relevant chunks in a RAG (retrieval-augmented generation) pipeline, the pattern in which retrieved passages are added to the prompt. It relies on text embeddings, which are lists of numbers that represent the meaning of a piece of text. Tomasz embeds every catalogue chunk and also embeds the visitor's question, so the actual meaning of both sides is captured, and then compares the embeddings mathematically. Claude can't generate embeddings directly, so he needs a specialized embedding model. The Claude Academy course on Google Cloud's Vertex AI uses `text-embedding-005` for this.